Rebuilding a production image just to add an interpreter feels excessive to the developer of a parking-garage notice writer. The image is minimal and can't run Python, and the service holds its identity token in memory, so the usual decoding script isn't an option.

The Claude Console can show the claims instead. The token is a JWT-SVID, the short-lived JSON Web Token that Idira Secure Workload Access (SWA) issues and that Workload Identity Federation exchanges for an Anthropic access token. Make a test call to the Claude API from the workload, then open the **Authentication events** tab (https://platform.claude.com/keys/workload-identity?tab=history) and read the claims there.

Check that `iss` is the registered issuer URL, `sub` is the SPIFFE ID that the federation rule matches, and `aud` contains `https://api.anthropic.com`. If Claude replies but no exchange appears, unset `ANTHROPIC_API_KEY` and `ANTHROPIC_AUTH_TOKEN` and call again.